**Separating project memory for all users**

*I administer Claude Desktop on third-party (3P). Rather than asking each person to flip a switch on every project, can I keep project memory separate across the whole deployment?*

Yes. Add these two tool names to the `disabledBuiltinTools` setting in your configuration:

```json
[
  "mcp__cowork__memory_list",
  "mcp__cowork__memory_read"
]
```

This keeps project memory separate for everyone. Without it, version 20.10192.0 or later shares memory by default: Claude can read, but not change, a user's memory inside a project and a project's memory outside it.

Expect one side effect. With both names listed, Claude also can't read the user's memory in scheduled tasks outside a project. The per-project alternative is for the user to turn off **Use account memory** in the project page's **Memory** row.